To allow or deny an upload before it is stored or seen by Claude, a Claude Enterprise organization using Inference hooks turns on **Check files**, which enables the beta file checks. Each covered upload is then decided by a single verdict from the organization's AI security server. The request uses the endpoint, headers, and signature that prompt and tool call frames use. Clicking **Test connection** won't exercise this path. The request has `type` set to `"file"` and is called a file frame.